After installing the Claude for Healthcare plugin, a consultant who advises surgical practices went looking through the files for a table of procedure codes and their official descriptions. He found none and wondered whether his download was incomplete.

Nothing was missing. The README of the plugin's `procedure-coding` skill explains that CPT descriptors are AMA-licensed, so no CPT data ships with the skill or its connector by default. This applies to the optional `cpt_codes` connector as well as to the skill itself.

The consultant has two ways forward in his evaluation. The skill uses a `cpt_codes` connector if one is configured. Without it, the skill proposes CPT codes from model knowledge and marks them as pending verification against the user's licensed CPT source, which he would then consult. Either way the plugin remains experimental and calls for qualified human review before any coverage decision.